**"Expand scope gradually"**

"Expand scope gradually" is advice on Claude Code from Anthropic's agentic coding guide. Once core functionality is working and tested, the user adds new requirements incrementally, asking Claude Code to write tests for each new feature first and implement it afterward. The guide says this prevents scope creep and maintains code quality. It also favors focused commands, such as "write tests for user registration" followed by "implement the registration logic to pass these tests", over one massive "build everything" request.